Every engineer at a parking garage payments company gets a standard dev container, and its startup script sets an Amazon Bedrock API key for some older tooling. Inside that container, Terraform halts whenever someone tries to manage the company's Claude agents.

The variable `AWS_BEARER_TOKEN_BEDROCK` is the cause. Claude Managed Agents does not accept an Amazon Bedrock API key, so the Anthropic Terraform provider stops if that variable is set while the provider block has `platform = "bedrock"`.

The fix is to clear it in the shell that runs Terraform:

```bash
unset AWS_BEARER_TOKEN_BEDROCK
terraform apply
```

No key takes its place. For Claude Managed Agents on Amazon Bedrock, the provider signs requests with AWS credentials, found through the default AWS credential provider chain or the profile in `aws_profile`. Those credentials must belong to the account in `aws_account_id`, or the provider stops for that reason instead.